NEC Corporation, one of the five Japanese launch partners of the Claude Partner Network reseller program, said that together with Anthropic it is helping Japanese enterprises and public sector customers move AI into production with Claude. NEC said it combines its systems integration and security expertise with lessons from using Claude company-wide as part of Client Zero, its practice of being its own first customer.